**`client.beta.sessions.events.list` for recovering a written file**

`client.beta.sessions.events.list` in the Python SDK returns a Claude Managed Agents session's event log (beta). If the agent produces a file through whole-file `write` calls, each call is an `agent.tool_use` event holding the full document in `ev.input["content"]`, and the last matching one is the final version. This does not apply to agents that patch files with `edit`; read the file itself in that case.

```python
unit_plan = ""
for ev in client.beta.sessions.events.list(
    session.id, limit=1000, betas=["managed-agents-2026-04-01"]
):
    if (
        ev.type == "agent.tool_use"
        and ev.name == "write"
        and ev.input.get("file_path", "").endswith("unit_plan.md")
    ):
        unit_plan = ev.input["content"]
```